# Decision guide: `/rewind`, `/clear` or the proxy operator?

After a history-related 400 error in Claude Code, the right response depends on where the refused content lives: in one turn, somewhere in the conversation, or on the path that the request travels.

**Choose `/rewind` when a particular turn is at fault.** The command, also reachable by pressing Esc twice, returns the conversation to an earlier checkpoint. It is the recovery for tool use or thinking block mismatches such as `duplicate tool_use ID in conversation history`: pick a checkpoint before the corrupted turn and continue. One exception applies to Opus 4.7 and Opus 4.8. Run `claude update` first, since versions before v2.1.156 can raise the error in normal tool use and rewinding doesn't clear it.

**Choose either command for content that can't be decrypted.** Results of the Claude API's hosted web search tool have encrypted fields readable by the API alone, and a request that replays undecryptable content, such as content made for another organization, is refused. ``Invalid `encrypted_stdout` in `encrypted_code_execution_result` block`` gets no automatic recovery from Claude Code. For that message, or for a web search decryption error that persists, rewind to before the turn that brought the content in, or run `/clear` to start a conversation without it.

**Use `/clear` as a test for system message errors.** With `role 'system' must precede an 'assistant' message`, a fresh conversation separates two causes. If the error comes back after `/clear`, the saved conversation isn't responsible and the request path is.

**Go to the operator when a proxy is involved.** If that system message error recurs on every turn behind a proxy or gateway set through `ANTHROPIC_BASE_URL`, connect without it to confirm where the error originates, then report the error to the people who run the service.